To show a law clinic student the origin of each citation in a research roadmap, Claude is told to attach a bracketed tag to all of them. Anything from the supervising attorney or case file reads `[user provided]`. Recall from training data reads `[model knowledge — verify]`, while web-search finds read `[web search — verify]`. Results pulled through a legal research connector show `[Westlaw]`, `[CourtListener]` or the MCP tool name. This tagging is the "Source attribution" rule of the `research-start` skill, in the legal-clinic plugin of Anthropic's claude-for-legal repository.